# Questions and answers: what happens between a failed Claude API call and the exception

**My logs show three requests for one line of code. Is that a bug?**
No. The Claude API SDKs make up to two more attempts after a failed first one, so three attempts is the default maximum. The client option that changes this is `max_retries` in Python, `maxRetries` in TypeScript and PHP, `.maxRetries()` in Java, `MaxRetries` in C#, `option.WithMaxRetries()` in Go, and `.max_retries()` in Rust. Setting it to `0` disables retries.

**Which failures earn another attempt?**
An `x-should-retry` response header, with the value `true` or `false`, decides whenever it is present. In its absence, the SDK tries again after connection errors, timeouts, and the statuses 408, 409, 429, and 500 and above. Go differs: its SDK retries some create methods in fewer cases.

**How long is the pause?**
A `retry-after` header sets the wait. Lacking one, the SDK backs off exponentially, from 0.5 to 8 seconds.

**Do these headers matter for plain HTTP clients?**
Yes. Code that skips the SDK has to honor `x-should-retry` and `retry-after` itself, and needs its own backoff and retry limit.

**Will more retries get me past a 429?**
Not always. A 429 `rate_limit_error` comes from hitting a rate limit and also from reaching the monthly spend cap, and the spend-cap kind keeps failing until access resumes, so keep retries after a 429 limited. The Messages API marks the spend-cap response with `"details": { "error_code": "enforced_spend_limit_reached" }`. Claude Managed Agents and other APIs that return this 429 omit the code. There the `message` is the only difference, and it should not be matched in code.